Claude Sonnet 5.6 reads replayed `thinking` blocks (reasoning stored from earlier turns) that were produced by Claude Opus 5.5, Claude Sonnet 5.5, Claude Haiku 5.5, Claude Opus 5 and earlier Opus, Sonnet and Haiku models. Claude Opus 5.6 starts from this same base set and extends it with three more producers: Claude Sonnet 5.6, Claude Fable 5.2 and Claude Mythos 5.2. These preserved-thinking rules for the Claude API have not yet been observed directly on either 5.6 model.